Nadia's nightly job at a university lists Claude usage by staff member, but many people are missing. After she added a loop to fetch the rest, it sometimes failed midway with HTTP 410.

The job calls the Claude API's Get Per-User Token Usage endpoint, a legacy Claude Enterprise report that needs a `read:analytics` key. When a response has `"has_more": true`, she passes its `next_page` cursor as the `page` parameter and keeps every other parameter unchanged. Here `NEXT_PAGE` holds that cursor:

```bash
curl -G https://api.anthropic.com/v1/organizations/analytics/user_usage_report \
    -H "Authorization: Bearer $ANTHROPIC_API_KEY" \
    -d 'starting_at=2026-09-01T00:00:00Z' \
    -d "page=$NEXT_PAGE"
```

The loop ends when `has_more` is false and `next_page` is null. A cursor can expire after the underlying data refreshes, typically every 4 hours, and the request then returns HTTP 410. On a 410, her job must restart pagination from the first page. New integrations should use `GET /v1/organizations/analytics/usage`.